**Will paid speed work with this application's setup?**

An application may be waiting on a part of the request that a paid speedup doesn't touch, may send traffic that runs into its rate limits, or may rely on a feature that can't be used alongside it. Its added cost also depends on what the price multiplier covers. All four questions arise for fast mode on the Claude API, which is set through the `speed` field. None should be answered from memory or assumption; the Fast Mode documentation is where to look them up.